**A colleague fed an API key to MCP tunnel setup instead of a setup token. We deleted the Secret, so we're fine now, right?**

Not yet. An API key or token stored by mistake during Claude Enterprise MCP tunnel setup stays valid, so deal with it according to what it is:

- **A connect token that an install uses:** replace the connect token instead of revoking it.
- **Any other key or token, your API key included:** revocation cuts off its other uses, so look for those first, then have it revoked.
- **A setup token for a different tunnel:** it's listed on that other tunnel's page.

Next time, record which credential the `tunnel-setup` Secret holds before deleting it. On a research preview tunnel, this guidance needs release 3.0.0 or later.